A developer building an auction site asks Claude to turn seller listings into JSON. Her schema has `minimum` on the starting bid, `maxLength` on the title and several string formats, and she has begun writing a script to strip out whatever the API won't accept.

With structured outputs on Claude Platform, the feature that has Claude answer in JSON following a schema, most SDK helpers already do that cleanup. When a schema uses unsupported features, they make four changes before sending it:

1. They remove unsupported constraints such as `minimum`, `maximum`, `minLength` and `maxLength`.
2. They add each removed constraint to the field's description.
3. They add `additionalProperties: false` to every object.
4. They filter string formats down to the supported list.

She can hand her original schema to such a helper and drop the script. The Java SDK is an exception: it transforms nothing, and its local validation rejects unsupported constraints.